With `agent-identity/signing-key.pem` generated, a cluster operator still has to make it available to the self-hosted Claude Managed Agents server that will sign agent tokens with it. On Kubernetes this takes two steps. The first stores the file as a generic secret:

```bash
kubectl -n cma-server create secret generic cma-agent-identity --from-file=agent-identity/signing-key.pem
```

The second tells the server chart which secret to use: its values file gets the secret's name, `cma-agent-identity`, as the value of `server.agentIdentity.secretName`.